**Our marks point at an old `elst_` ID. Are they stale?**

*Months ago we marked a few hundred Claude API user profiles as eligible for zero data retention, and each mark names the eligibility list version we matched against. That version might even be retired by now.*

They're still good. Anthropic versions its ZDR eligibility list: whenever it adds or removes companies, the result is a new version, and it can also retire a version. Neither event changes a mark you've already set on a user profile, so there's nothing to send again.

Versions matter for the marks you haven't made yet. Use the new file for end customers who aren't marked, and don't send a retired version's ID in a new mark, because that request returns a `400` error.